**Q: I thought MCP servers always ran on your own machine. Is that still the only option for Claude?**

It isn't. A Model Context Protocol (MCP) server, the program behind a Claude connector, runs in one of two places: on the user's device, which is called local MCP, or on the internet, which is called remote MCP. The location decides which integrations the server suits:

| Type | Where it runs | Suits |
| - | - | - |
| Local MCP | User's device | Desktop integrations, local tools |
| Remote MCP | Hosted on the internet | Web services, cloud applications |

Either kind exposes tools, resources and prompts to Claude. Choose by asking where the thing that you want to integrate lives.